Sending a teammate straight to one event, instead of to a whole Claude Managed Agents session, needs only the session's Console URL and the event's ID. This is useful when writing an error report, though the Console session viewer that the link targets is limited to Developers and Admins. Build the deep link by adding `?event={event_id}` to the end of the session URL.